The `name` field in `plugin.json` has a pattern that the Claude plugin directory checks: lowercase letters, digits, and hyphens, up to 64 characters, starting and ending with a letter or digit. This value fits:

```json
{ "name": "acme-weather2" }
```

Non-ASCII characters block submission, with the finding **Non-ASCII identifier**. Any other break of the pattern, such as uppercase letters, produces only a warning, so the plugin can still be submitted.